**`created_by` in `anthropic_beta_bedrock_memory_store`**

`created_by` is a read-only attribute of `anthropic_beta_bedrock_memory_store`, the data source in the public beta Anthropic Terraform provider that retrieves a memory store, a named container for agent memories on Amazon Bedrock. It identifies the caller that created the memory store. When no creator was recorded, it is null. Its nested schema has four attributes:

```
created_by (Attributes)
  iam_user_actor  (Attributes)
  person_actor    (Attributes)
  role_actor      (Attributes)
  root_user_actor (Attributes)
```